**Questions and answers: what a variant manifest preserves**

These answers concern the variant manifest contract in the claude-for-manufacturing plugin, published in the GitHub repository anthropics/claude-plugins-official. The manifest lists the design variants that `design-space-explore` produced, and `trade-study-report` reads it.

*Can failed variants be deleted to tidy the table?*
No. The contract says a failed variant is never dropped. Once its row is gone, a reader cannot distinguish it from a variant that no one thought of, and the resulting trade study would report a smaller design space than was really explored.

*Why might an older manifest name a CAD backend that is no longer allowed?*
Version 3 of the contract, dated 2026-10-13, took a second CAD backend out of the permitted values of the `cad_backend` header field. That backend was never wired up, and its removal was the only change in version 3. A version 2 manifest may still hold the removed value.

*Is such a manifest rejected?*
It is not. The contract handles it through its missing-behavior rules for the consumer. If `cad_backend` is something other than `fusion` or `none`, `trade-study-report` degrades: it reads the rows as they stand and tells the reader that the plugin does not support the named backend.

*What is lost in that case?*
The document references cannot be reopened, and the report says so. These are the `document_ref` values that point to CAD documents in the unsupported backend.